The founder of a wedding-seating planner created her company's Google Cloud project and assumes she can change anything that touches it. She is preparing a bucket to hold her Claude workspace's safety data, and the first part of the job is checking organization policies.

The feature is customer-owned storage in Enterprise Frontier Safeguards (beta) on Claude Platform, which keeps a workspace's Sealed Safety Data in a Google Cloud Storage bucket in her own account. If the check shows that a policy must change, the change takes `roles/orgpolicy.policyAdmin`, granted on the Google Cloud organization. Her Project Owner role covers the project-level requirement for setup, but it doesn't include `roles/orgpolicy.policyAdmin`. She should obtain that organization-level role, or line up a colleague who holds it, before she begins.